A user who says "is this exempt", "can we classify this as", "do we have to pay overtime for" or "what's the rule in [state]" is using wording that one skill in Anthropic's employment-legal plugin is written to handle. Any other employment law question qualifies too. The skill, found in the GitHub repository anthropics/claude-for-legal, is wage-hour-qa, and it is invoked as `/wage-hour-qa` with a `[question]` argument.